**Q: I want my Terraform-managed Claude agent to fetch pages only from our own site. If I list example.com as a permitted domain, docs.example.com is covered too, right?**

Right. In the Anthropic Terraform provider's `anthropic_beta_agent` resource, `allowed_domains` on the `web_fetch` tool is a List of String that restricts fetching to URLs whose host is one of the listed domains or a subdomain of one.

```terraform
tools = [{
  agent_toolset_20260401 = {
    configs = [{ web_fetch = { allowed_domains = ["example.com"] } }]
  }
}]
```

Each entry must be a plain hostname like "docs.example.com", with no scheme, port or path. The list holds at most 64 entries. An empty list is rejected, so omit the field instead of writing one. It also cannot be combined with `blocked_domains`, the list of hosts that the tool never fetches.